**Q: Which organizer goes with which reading or analysis task in `k12-lesson-differentiation`?**

The ELA reference of Anthropic's `k12-lesson-differentiation` skill has a table that pairs each literacy task with a primary scaffold, the main support for below-level students. The reading, analysis and vocabulary pairings are:

- Reading comprehension (narrative): a story map with character / problem / event sequence / resolution.
- Reading comprehension (informational): a main idea + evidence organizer.
- Text analysis (author's craft, structure): an annotation guide plus a "The author does ______ to ______" frame.
- Compare/contrast (texts or characters): a T-chart or Venn with labeled categories.
- Vocabulary in context: a word map with definition / example / non-example / sentence.